`type`, when set in `new File()` or in the `toFile()` helper, is how you pick the content type of an upload in the Anthropic TypeScript SDK. Without that choice, the SDK follows two rules. A `File` or a `fetch` `Response` passed directly goes out with the content type the object already carries. An upload with no type at all, a stream for example, goes out as `application/octet-stream`.

```typescript
import Anthropic from "@anthropic-ai/sdk";

const client = new Anthropic();

await client.files.upload({
  file: new File(["my bytes"], "file.txt", { type: "text/plain" })
});
```